**Two ways to keep sessions after a pod is reaped**

In the Claude Agent SDK hosting cookbook (anthropics/claude-cookbooks), `server.py` writes transcripts and its caller-ID → SDK-ID map to `CLAUDE_CONFIG_DIR=/data`. In the Kubernetes tier, where a gateway gives each session its own pod, that directory sits on the pod's ephemeral filesystem. Follow-up messages resume the conversation, exactly as in Tier 1 (local Docker) and Tier 2 (Modal), for as long as the pod lives within the idle-timeout window. Once the pod is reaped, `/data` disappears, and the next message on the same `session_id` lands on a fresh pod that has no history.

The cookbook calls this fine for a demo and says that production needs durable storage that survives pod recycle. It offers two options.

| | PersistentVolumeClaim (PVC) | `SessionStore` mirror |
|---|---|---|
| What changes | A PVC is mounted at `/data` in place of the pod's local disk. | The SDK's `SessionStore` mirrors `/data` to external storage. |
| Mechanism | The gateway reattaches the same PVC when a session returns. | The local-disk write still happens first, and the store receives a mirror. |
| Effect on `server.py` | It works as-is. | It needs a small hook that the cookbook does not yet include. |
| Point to note | Each session becomes coupled to a volume in one zone. | `mirror_error` is non-fatal. |

The `SessionStore` route is the one described in the "Making it production-ready" section of the cookbook's notebook. The PVC route leaves the agent server untouched but puts the reattachment work on the gateway.